**Q: If Claude sends a broken expression to the cookbook's calculator tool, will my evaluation crash with an exception?**

It won't. The `calculator` function in the Claude Cookbook "Tool evaluation" notebook (Python, September 10, 2025) catches the exception and returns an error message as text:

```python
def calculator(expression: str) -> str:
    """A basic calculator that performs arithmetic operations."""
    try:
        result = eval(expression, {"__builtins__": {}}, {})  # noqa: S307
        return str(result)
    except Exception as e:
        return f"Error: {str(e)}"
```

Both paths return a string: `str(result)` on success, and `Error: ` followed by the exception text on failure. The notebook's agent loop sends that string back to the model as the tool result, and the task continues. The `eval` call is there for demonstration only, and production code should use something safer, such as a math expression parser.